Two items sit on the to-do list for a warehouse inventory chatbot built on Claude Platform: keep the current arrangement in which Anthropic stores none of the bot's prompts or responses, and add the company's own encryption key to the same workspace. The developer assumes that both can be ticked off in one afternoon.

They can't. The first item is legacy zero data retention (Legacy ZDR) and the second is customer-managed encryption keys (CMEK), and on Claude Platform the two can't share a workspace. CMEK encrypts stored data, and under Legacy ZDR Anthropic doesn't store prompts or responses, so a key has no such data to encrypt.

To use a key, the developer needs a workspace with Standard data retention (30 days) or one that uses Enterprise Frontier Safeguards (EFS), which is in beta.